Priya runs marketing for a regional chain of bike shops. Each Monday she logs in to a handful of dashboards, copies numbers into a spreadsheet, and then goes back into each ad account to act on what she found. She wants one conversation where she can both ask questions and make edits.

Windsor.ai, a plugin listed in the Claude marketplace at claude.com/marketplace/plugins/windsor-ai-connector, is described as doing both halves of that job. According to its listing, a user can ask Claude about data from 350+ sources in one chat and then make changes to campaigns, posts and listings. Priya can add it from that page with the "Add to Claude" link, ask about last week's results, and follow up in the same chat with the changes she wants.